**`org:admin`: scope, role and variable**

`org:admin` is the scope required on the access token for each Admin API request that an Anthropic SDK makes for customer-owned storage, part of Enterprise Frontier Safeguards (EFS, in beta). The account behind the token must also hold the admin role. SDKs get the token from the `ANTHROPIC_AUTH_TOKEN` environment variable, and `ANTHROPIC_API_KEY` should be unset. Because the token is short-lived, a request may come back with a 401 error, and the remedy is to get a new token.